Far more people wanted to attend Code with Claude in person than Anthropic had expected, according to the company. Its stated aim in responding was to let more people have the event experience, so it added a second day reserved for independent developers and early-stage founders. That added day, scheduled for 11 June 2026 in Tokyo, was Code with Claude: Extended Tokyo.